**I'm new to Claude Managed Agents. I logged an `agent.thinking` event expecting to read the agent's thoughts, but there's no text in it. Did I parse it wrong?**

Your parsing is probably fine. In the beta session event stream, `agent.thinking` (`BetaManagedAgentsAgentThinkingEvent`) is a progress signal and carries no content. It tells you that the agent is making forward progress through extended thinking.

The event has three fields:

- `type` is always `"agent.thinking"`.
- `id` is a string that uniquely identifies the event.
- `processed_at` is a date-time string recording when the thinking was produced.

It suits an activity indicator in an interface. The agent's response in the conversation arrives separately, as an `agent.message` event.